**The Config page in the Claude for Government tenant admin portal**

Config is where tenant administrators set Claude for Government product settings that take effect in every organization of the tenant. Locking is optional: a tenant administrator may lock a setting, and a locked setting cannot be overridden by the organizations. The page is part of the tenant admin portal.